**Before I format `amount` with a dollar sign: what unit does Claude's cost endpoint use, and how should I group it?**

`amount` on `GET /v1/organizations/analytics/cost` is in cents. A sum of 2500 means $25, so divide by 100 before displaying dollars.

For a spending profile from the Usage and Cost Analytics API, group three ways and sum `amount` across the rows:

```
GET /v1/organizations/analytics/cost
  group_by[]=model
  group_by[]=cost_type
  group_by[]=token_type
```

Of the three, `token_type` is the grouping that exposes the cache split in money terms. Use the same date range as your `/v1/organizations/analytics/usage` read so that the token and cost profiles match.